**Why are only some of our vault credentials' secrets in the secret manager? We connected it to self-hosted Claude Managed Agents last month, and the older ones never appeared.**

They won't appear, because configuring a secret manager applies only to new credentials. From the moment it's configured, the server keeps the secret of each new vault credential in the secret manager instead of in the database. Secrets that the server stored earlier stay in the database.

Your deployment now has secrets in two places: credentials created before last month's change have theirs in the database, and credentials created since then have theirs in the secret manager.